A turn that ended with `pause_turn` can be continued in its original container, and files can be kept available from one Messages API request to the next. Each case calls for sending the container's id back. When no Agent Skills are involved, the Anthropic Go SDK takes that id through the non-beta `OfString` variant of the `Container` field on `anthropic.MessageNewParams`.

```go
next := anthropic.MessageNewParams{
    Model:     "claude-opus-5-6",
    MaxTokens: 16000,
    Container: anthropic.MessageCreateParamsContainerUnion{OfString: anthropic.String(id)},
    Tools: []anthropic.ToolUnionParam{
        {OfCodeExecutionTool20260521: &anthropic.CodeExecutionTool20260521Param{}},
    },
    Messages: messages,
}
```